Preparing a research brief, organizing a set of files, producing a document or analyzing data often takes many steps, and Anthropic's tool for that kind of complex work is Claude Cowork. A person who wants to use it away from the desktop should check their plan first. On Pro and Max, Claude Cowork is also on web and mobile. For Team plans that web and mobile availability is a beta, and on Enterprise plans it is a beta that requires an admin to have turned it on.